**Q: To keep things simple, could I attach `AnthropicSelfHostedEnvironmentAccess` to every engineer's role on Claude Platform on AWS, not only the workers?**

Don't attach it that widely. The `AnthropicSelfHostedEnvironmentAccess` managed policy includes the AWS IAM action `aws-external-anthropic:ProcessEnvironmentWork`. A self-hosted sandbox worker uses that action to poll for environment work items, acknowledge them, send heartbeats, stop them and post results. It should be granted only to principals that actually run self-hosted environment workers, so the managed policy belongs on the worker role. Engineers who just want to look at work items or work stats can do that with `GetEnvironment`, which authorizes `GET /v1/environments/{id}/work` and `GET /v1/environments/{id}/work/stats`.